Hana, a data analyst, spent an afternoon writing detailed instructions for how Claude Code should build her weekly sales report. One short summary line at the top of the file is left, and she is tempted to treat it as a label and type two words.

That line is the `description` field of her Agent Skill, and it is the most important field in the frontmatter, the YAML block at the top of SKILL.md. It is required, and it tells Claude when to use the skill: Claude uses the description to decide whether the skill matches a request. Hana has a maximum of 1,024 characters to work with, which leaves room for full sentences:

```yaml
---
name: weekly-sales-report
description: Builds the weekly sales report from the exported sales data. Use when asked for the weekly report or weekly sales numbers.
---
```